# Code review: message handling in an agent loop on Claude Sonnet 5.5

The harness under review calls Claude Sonnet 5.5 and Claude Haiku 5.5 through the Claude API and replays `thinking` blocks. Its loop, in pseudocode:

```
after each tool round:
    append user message: [tool_result blocks]
    append system message: user_words + " Reminder: run the tests."
before each request:
    redact(all earlier messages)
```

**Comment 1: the user's words are in the wrong role.** Both models are trained against prompt injection arriving through tool results. Either may treat a system message right after a tool result as untrusted and disregard it, and the user's request would be lost. Put those words in a `text` block following the last `tool_result` of the same `user` message.

**Comment 2: two authors share one block.** The reminder is a harness notice. Give it a separate mid-conversation system message after the `user` message, and never join it to what the user said.

**Comment 3: the reminder fires every round.** Claude Sonnet 5.5 can ignore your own instructions and reminders when they come after every tool result. Do not send one after each.

**Comment 4: redaction edits sent history.** The prefix check asks whether the conversation before a replayed thinking block is unchanged, and this pass rewrites turns that were already sent. Redact once, before a turn is first sent.

Revised loop:

```
after each tool round:
    content = redact([tool_result blocks, text block with user_words if any])
    append user message: content
    if a reminder is due (not every round):
        append system message: reminder
```

The placement changes in comments 1 and 2 do not affect the prefix check, because both forms are append-only.